**I'm writing a parser for the result of updating a Google project's data controls. What does a successful response look like at the top level?**

An HTTP 200 from the Claude API's beta Update Google-Managed Project Data Controls endpoint is one JSON object whose `type` is `"google_managed_project_data_controls"`. Anthropic's example response has five top-level fields:

- `cmek`: the customer-managed encryption key control
- `project_number`: the Google Cloud project's number
- `storage`: the customer-owned storage control
- `type`: the value given above
- `updated_at`: a timestamp

The object holds the project's key and bucket settings for Claude on Google Cloud's Agent Platform. Your organization has one for each Google Cloud project that it has proved it owns, and you can read and update it but cannot create or delete it.